Tomás is reviewing a junior colleague's pull request for a travel agency's app. The colleague asked where the objects for messaging, video calls and booked callbacks come from, and how his own view controller gets attached to each.

According to the Zoom plugin's Contact Center iOS patterns, all three come from one singleton (a single shared instance), `ZoomCCInterface.sharedInstance()`. Each service has its own accessor and its own delegate property: `chatService()` pairs with `chatDelegate`, `videoService()` with `videoDelegate`, and `scheduledCallbackService()` with `scheduledCallbackDelegate`.

```swift
let chat = ZoomCCInterface.sharedInstance().chatService()
chat.chatDelegate = self

let video = ZoomCCInterface.sharedInstance().videoService()
video.videoDelegate = self

let scheduled = ZoomCCInterface.sharedInstance().scheduledCallbackService()
scheduled.scheduledCallbackDelegate = self
```

Tomás can point his colleague to these pairs and check that each service in the Zoom Contact Center iOS code sets the delegate whose name matches it.